The m5-onboard skill, which provisions M5Stack devices as part of Anthropic's cwc-makers plugin, has a backstop search for the binary of `esptool`, its flashing tool. Alongside the check that `esptool` is importable, it looks in one location per operating system:

- macOS: `~/Library/Python/*/bin/`
- Linux: `~/.local/bin/`
- Windows: `%APPDATA%\Python\Python3XX\Scripts\`